`contents` is the required field of `ReadResourceResult`, the result of a `resources/read` request in the Model Context Protocol (MCP) 2026-07-28 schema, that holds what the server read. It is an array, and each element has one of two types: `TextResourceContents` or `BlobResourceContents`. A client parsing the result therefore has to handle both item types.

```typescript
contents: (TextResourceContents | BlobResourceContents)[];
```